Budget season has arrived at a company that sells inventory software to grocery chains. The VP of engineering wants to roll Claude Code out to two more teams, and finance wants to see what the pilot cost and where the tokens went before approving anything.

The Claude Code Analytics API supplies that evidence. It reports token usage and estimated costs broken down by Claude model, so the VP can show which models account for the spending. The cost figures are estimates and should be labeled that way on slides. The data can be exported to build executive dashboards and reports for management teams, and it provides metrics for justifying and expanding Claude Code adoption internally.

An analyst with Admin API credentials calls `/v1/organizations/usage_report/claude_code` once per pilot day, setting `starting_at` to each date, and combines the results into the report.